A hobbyist who built a homebrewing-log agent on Claude Managed Agents wants Claude to learn from last season's conversations, but wonders whether those chats still exist or were cleared automatically when they ended.

Unless the hobbyist removed them, they are still there. Sessions in Managed Agents are stateful resources, and their transcripts persist until you delete them. Those transcripts are what Dreams work from: a dream, available in research preview on the Claude API by access request, reads 1 to 100 past sessions together with a memory store (the agent's saved notes) and produces a reorganized store.

Dreams are not eligible for zero data retention (ZDR). One exception exists: self-hosted Managed Agents under Legacy ZDR. Clearing out old brewing conversations is therefore a step the developer takes by deleting them.